A figure that a checker has corrected or could not confirm gets specific treatment when the Clinical Trial Forecast skill folds research answers into a report section's synthesis. A value marked CORRECTED replaces the original, which is dropped or flagged. An unverifiable value stays in the text, labelled "(unverified)". Whatever the verdict, the primary citation is retained for each number. These rules appear in the integrator prompt in the anthropics/life-sciences repository, and the verdicts come from the "Number check" that an independent checker writes at the end of every answer file.